A user may see a permission prompt a second time after a session moves to a new worker. The cause is that session-scoped allow rules are discarded at the move whenever the deny and ask rules cannot all be kept. This behavior applies to Claude Code cloud sessions and was introduced in Claude Code 2.1.319.